Even with computer use switched on in Claude Desktop's Code tab, Claude can only view a browser, and it is limited to clicking in a terminal or an IDE. These limits push Claude toward tools made for the job, like Claude in Chrome for browser tasks or Bash for commands, rather than screen control. The mechanism behind the view-only and click-only caps is the set of per-app access tiers.